**Claude's session ended right after I edited one channel**

*Q: Odd one. Our designers were mid-task with Claude in Slack, I updated how Claude handles guest users in just their channel, and the session stopped. I thought only workspace-wide edits could do that?*

A single-channel edit can do it as well. The setting you changed is the Claude Tag guest policy, which decides what Claude does while a Slack guest is present. Changing it on one channel can end Claude's running sessions in that channel. A workspace change carries the same risk more broadly, in the channels that inherit the policy.

When you next change a channel's guest policy through the Claude Tag API (in beta, and available only to Claude Enterprise organizations), tell the people working there first, or wait until their work with Claude is finished.